After an OAuth token refresh fails in Claude Managed Agents (beta), the right response depends on the type of error, so find the cause first. For an `mcp_oauth` credential kept in a vault (a user's credential collection), run a validation and read `status` on what comes back. TypeScript offers `client.beta.vaults.credentials.mcpOAuthValidate(...)`, and the endpoint is `POST /v1/vaults/{vault_id}/credentials/{credential_id}/mcp_oauth_validate`. With existing `credential` and `vault` objects, Python code uses `mcp_oauth_validate`:

```python
validation = client.beta.vaults.credentials.mcp_oauth_validate(
    credential.id,
    vault_id=vault.id,
)
print(validation.status)  # "valid", "invalid", or "unknown"
```